A Mac user who wants Apple Notes, Reminders, Calendar, Contacts, Messages and Mail available inside Claude can find a plugin for this in the Claude marketplace. The connection to those six apps goes through Outliner Pro on the user's own Mac. The plugin is named Outliner.